A makerspace volunteer is helping a visitor whose new app misbehaves on the handheld. The small screen tells them little, and they want to see what the device is reporting while it runs.

For an M5Stack Cardputer-Adv running the Cardputer Buddy bundle, the cardputer-buddy skill in the cwc-makers plugin points to `tail_serial.py`, one of the dev loop tools in `buddy/scripts/` of the local `build-with-claude` clone. It watches the device's serial logs:

```bash
python3 buddy/scripts/tail_serial.py --port <PORT>
```

The value for `<PORT>` is whatever `detect.py` reported on its last run, for example `/dev/cu.usbmodem1101`. Watching device serial logs is one of the uses the skill lists, and "tail the device" is among its trigger phrases, so the volunteer can also ask Claude with those words.